**Passing shell-exported gateway variables to a background session**

Gateway variables exported in a terminal reach a background session in Claude Code's agent view (research preview) under specific conditions. The restart has to be run from a terminal where they are exported, inside the folder named by the `No LLM gateway` message. The supervisor, which is the background service that runs the sessions, must also have been launched from a shell exporting that same gateway. A supervisor started elsewhere needs restarting from this terminal, followed by a second run of the command. The command itself, with the ID taken from the message, is:

```bash
claude respawn <id>
```